Adding new items to an AthenaHQ workspace from Claude is served by tools such as `create_content`, `create_location`, `create_pillar`, `create_prompts`, `create_saved_view`, `create_topic` and `add_brand_facts`. For editing there is `edit_content`, and for approval there is `approve_brief`. All nine appear in the tool list of the AthenaHQ plugin in the Claude marketplace, which helps authorized users analyze and improve a brand's AI visibility.